After a seasonal campaign, a garden-supply retailer wants to tear down its planting-advice agent on Claude Managed Agents on Amazon Bedrock. The developer assumes that the agent can be switched back on next spring, and is about to run `terraform destroy`.

With the Anthropic Terraform provider, destroy treats the platform's beta resources differently. An `anthropic_beta_bedrock_agent` is archived permanently. An `anthropic_beta_bedrock_memory_store` or an `anthropic_beta_bedrock_memory` is deleted. If the retailer wants this same agent again in spring, destroying it is the wrong move.

Bedrock agents and memory stores have deletion protection, set by the `deletion_protection` argument, which defaults to `true`. While it is on, a destroy that would remove a protected resource fails at the plan and nothing is destroyed. For a deliberate teardown, the developer turns protection off in one apply and destroys afterward.